# Forum thread: "Do I need to clean thinking blocks out before downgrading models?"

**Question.** My Claude API chat service sends some turns to an older model that can't read the newer model's `thinking` blocks. I planned to delete those blocks at the switch, and perhaps keep a separate history per model. Is that the right preparation?

**Accepted answer.** Leave the blocks where they are. Each block's `signature` records the model that produced it, and the API already leaves out any block that the current model cannot read. Deleting them yourself buys nothing and has two costs:

1. The reasoning is gone for good when the conversation comes back to the newer model.
2. The removal is an ordinary prefix break, meaning an edit to the conversation that precedes a replayed block. When the blocks came from the middle of the history, the pattern is `predecessor_missing`.

A history rebuilt from what each model was shown has the same flaw.

Send every model the same `messages`, thinking blocks included, and keep the beta header and the `block_binding` field in place across the switch. Acceptance of the `block_binding` object depends on the request's `thinking` type. On every model that runs the check, that type is `adaptive`.

One difference in `messages` is permitted: if a model doesn't accept `role: "system"` messages, omit those from that model's requests.

**Follow-up from the asker.** Then the older model still answers without the earlier reasoning?

**Reply.** Yes, and no history edit changes that. If those turns need the reasoning, hold the conversation on the model that produced it and switch models only when a new conversation starts. If you need the older model on those turns, accept that they run without it.